**Q: I sent @Claude the wrong instructions in a Slack thread and fixed them by editing my message right away. It's still doing the original thing. Should I delete my reply instead?**

Deleting won't help either, because Claude Tag has already read the original. An edit reaches Claude as a new update in the thread, which it may or may not act on, and an edit never undoes work already in progress. A deleted reply doesn't reach Claude at all.

To retract something, say so in a new reply, such as "ignore that, do X instead". You can also start a fresh thread for a clean session. The thread's first message is the exception: deleting that one makes Claude stop working in the thread and closes the session.